# Worked example: recovering Claude for M365 chats in a gateway deployment

Dana uses Claude for M365 in Excel and Outlook on Windows. Her company runs a third-party platform deployment through a gateway, with no Claude account sign-in. Her history disappeared after an Office update, and an administrator has already backed up and listed her store folders.

**Choosing the earlier store.** The listing shows two `.indexeddb.leveldb` folders. One was last written the day before Dana's history stopped appearing, which identifies it as the earlier store. Had the folder with that timing been a newer-format one, named exactly `https_pivot.claude.ai_0`, the administrator would have stopped, because the restore steps cannot handle it.

**Finding the destination.** With Excel as the only Office app running, the administrator opens the Claude pane, sends a test message, keeps the pane open and runs:

```powershell
Get-CimInstance Win32_Process -Filter "Name='msedgewebview2.exe'" |
  Select-Object -ExpandProperty CommandLine |
  Select-String -SimpleMatch 'Wef\webview2'
```

The path given as `--user-data-dir` is the folder Office is using, and `Default\IndexedDB` inside it holds the current store.

**After the swap.** Dana's skills are back, yet some chats are not listed. In this kind of deployment there are three possible causes:

- Chats saved under a per-installation identifier stay on disk but unlisted, since the update created a new local storage with a new identifier.
- Chats saved under the Entra ID sign-in show up once Office supplies that sign-in. An Office build lacking nested app authentication never supplies it.
- Chats saved under another connection, such as a previous gateway URL, show up when that connection is used again.

Dana's company did change its gateway URL. Before she switches back, the administrator warns her that signing out to change the connection deletes Outlook conversations, restored ones included, so she first saves those she needs with **⋮ > Download Transcript**.